HTTP 403 in Claude Desktop on 3P, when connected to Claude Models on Google Cloud (Anthropic managed), points to the Google Cloud project and the account's role on it. That service is the Claude API, operated by Anthropic and billed through Google Cloud. Check three things: the project ID is right, `claude.googleapis.com` is enabled on the project, and the connecting account has `roles/claude.user` there. Every person or service account that connects needs that role, which applies to every workspace in the project.